# Troubleshooting: no new Code Review result on a GitHub pull request

**Symptom:** You opened or pushed to a pull request and expected Code Review, Claude's pull request reviewer that runs on Anthropic infrastructure, to comment. Nothing new appeared.

**1. Is the organization eligible?** Code Review serves organizations on a Team or Enterprise plan whose repositories are on GitHub. It isn't available with Zero Data Retention enabled or the HIPAA configuration applied, and it isn't yet available with customer-managed encryption keys (CMEK).

**2. Has it been turned on?** An Owner or Claude Ship admin has to enable it. Part of that setup is installing the Claude GitHub App, which is how a review reaches the repository, and choosing the repositories.

**3. What is the repository's setting?** Whether pull request activity starts a review depends on a per-repository setting for when reviews run, which an Owner can change.

**4. Is the pull request a draft, or does it come from a fork?** Where reviews run automatically, opening a pull request or pushing to it can start one. Drafts and forks are the exceptions to that automatic start.

**5. Was there already a review?** After some pushes, Code Review keeps the earlier result and doesn't run again.

**6. Did someone ask by comment?** This comment on a pull request starts a review, whichever option is set for when reviews run:

```text
@claude review
```

The command works only from a person with write access to the repository. If the commenter lacks write access, ask a teammate who has it to post the comment.